**`managedMcpServers` and Claude's control of the servers**

`managedMcpServers` is the Claude Desktop on 3P key that makes an administrator's managed MCP servers available in Code sessions. In Claude Desktop 20.24353.0 or later, Claude can act on these servers from inside a Code session: it can check which of them work, reconnect one that failed, and turn one on or off for the user. Claude asks the user before turning a server on or off, unless the session is in **Auto mode** or bypass permissions mode.